Users who wanted to read what had changed in Claude Code gained a way to bring up the release notes whenever they liked, from within the tool, on April 2, 2025. Claude Code 0.2.37 delivered this as a new slash command, meaning a command that begins with a forward slash. Its name was `/release-notes`.